Marguerite writes the onboarding notes for a publishing house, and the IT team has handed her this configuration for Claude Desktop on third-party (3P). She needs to tell editors what they'll see.

```json
{
  "inferenceModels": [
    {
      "name": "acme-claude-sonnet",
      "behavesAs": "claude-sonnet-5"
    }
  ]
}
```

The `behavesAs` field, available in Claude Desktop 4.29.0 or later, gives an alias the controls of the Claude model behind it. The picker therefore shows `acme-claude-sonnet` with Claude Sonnet 5's effort levels, which set how much thinking goes into a response, in both the Claude and Code tabs. Claude Sonnet 5's **Thinking** switch appears in the Claude tab.

The alias starts at Claude Sonnet 5's recommended level. IT can still change that, since `defaultModelEffort` (the default model's starting level) and `maxEffort` (a per-model cap) continue to apply.